A single counter-example is enough to falsify wording like "Always", "Every", "100% accurate" or "Never goes down". Suggested replacements are, in order, "Typically", "Most", a specific substantiated percentage tied to a benchmark, and "99.9% uptime" backed by a service level agreement (SLA) that defines the figure. Whether qualifying language cures the problem has to be researched for the applicable jurisdiction. Anthropic's marketing-claims-review skill, in the claude-for-legal repository's product-legal plugin, groups these phrases as absolute claims.